The Agent (once) → Session (every run) flow is mandatory in Claude Managed Agents (beta), Anthropic's hosted surface for server-managed stateful agents. An agent is the persistent config: you create it a single time and refer to it by ID afterward. A session corresponds to a run. The `model`, `system`, and `tools` settings live on the agent and never on the session.